**Q: What does the tax-season-organizer skill do if I ask for an estimate after every quarterly due date has gone by?**

In Anthropic's small-business plugin, the tax-season-organizer skill splits the estimated tax liability only across quarters that are still ahead. Quarters whose due dates have passed are left out of that division. When no quarters remain, the skill tells Claude to say that the balance is due with the return and to note the filing deadline. Any quarter that passed with nothing paid is handled on its own terms: Claude is told to name it by amount and date and to refer the penalty question to the accountant.